Which files in `data/` have to be regenerated? A developer at a piano-tuning service asks this as the certificate guarding Claude's path to the appointment server nears its end date. She set everything up by hand.

For an MCP tunnel (research preview on Claude Platform) on Docker Compose without programmatic access, the file to replace is the server certificate, `data/tls.crt`. The commands reuse `data/tls.key`, `data/ca.crt`, `data/ca.key` and `data/tls.ext`, and the CA registered in the Claude Console stays as it is. From `mcp-tunnel/`, setting `TUNNEL_DOMAIN` first in a fresh shell:

```bash
export TUNNEL_DOMAIN=YOUR_TUNNEL_DOMAIN_HERE
openssl req -new -key data/tls.key -out /tmp/server.csr \
  -subj "/CN=${TUNNEL_DOMAIN}"
openssl x509 -req -in /tmp/server.csr \
  -CA data/ca.crt -CAkey data/ca.key -CAcreateserial \
  -out data/tls.crt -days 90 \
  -extfile data/tls.ext
```

The new certificate is signed for 90 days, and the proxy reloads it without a restart.